**Q: When is "just run setup again" the wrong move for an MCP tunnel in Claude Enterprise?**

A: Two situations stand out.

First, setup doesn't run at all when your certificate option is your own server certificate. Deployments made with `kubectl apply` require that option, so setup doesn't run on them.

Second, setup sometimes needs a token, for example to add its certificate authority (CA) to the tunnel. If it has no valid token, follow the procedure for running setup with a new token instead of rerunning it. That procedure starts with asking an Owner to create a setup token for the tunnel under **Setup tokens**.

In general, run setup only when a documented step or fix calls for it.